**Limited repeat runs: which cells should get them?**

Repeat runs in a Claude model × effort cost search belong near the cells where the winner is expected. For a workload that writes a lot, takes many turns and responds to effort, those are the low-effort cells of the most capable tiers. When a workload mostly reads input, finishes in one shot and barely reacts to effort, the bottom rows get the repeats. The step that makes this call is the round-0 diagnostic. Its authority ends at the repeat budget, and it never decides which cell the staircase walk enters.